A scheduled deployment now exists twice in the Claude API, or a CI apply is suddenly refused: either outcome can follow a lockfile commit that never landed. The duplicate arises when `ant apply` (the `ant` CLI) finds no record of what the last run created; the refusal comes instead when that run had updated a resource too. Check whether GitHub rules block direct pushes of `claude-lock.json` to the default branch. If they do, list a GitHub App among the ruleset's bypass actors and pass its installation token as `token` to `actions/checkout`.